When a colleague reports that Google stopped them on the way into the Claude Console for Claude Models on Google Cloud (Anthropic managed), send the case to someone with the **Service Settings** privilege in the Google Admin console. That person fixes it by allowing the Claude Console app there. Meanwhile, the colleague may see an administrator's message or a way to ask for access. An error code such as `access_not_configured` or `admin_policy_enforced` accompanies this Google page, which reads "Access blocked".